Nkechi runs a small design studio and has noticed that several people in her city are building things with Claude, though they rarely meet one another. She wonders whether Anthropic backs anyone who wants to take charge of bringing them together.

The Claude Community Ambassadors program exists for that role. It is an Anthropic program for people who build and lead the Claude community in their own city. An Ambassador does three things: hosts local events, brings builders together, and partners with Anthropic to shape the future of Claude. Anthropic says the program gives Ambassadors everything they need to create a thriving community of builders locally. Nkechi's way in is to complete the program's application, which asks about her background, her experience and why she wants to build her local Claude Community.